Kenji's prototype fetches a JSON document from a remote tool server, grabs the login provider's address out of it, and immediately fires a request at that bare address. A reviewer comments that something is missing between those two lines.

Two steps belong there, according to the example flow in the Model Context Protocol (MCP) specification, version 2026-07-28. The document Kenji fetched is the protected resource metadata, published by the MCP server in its role as resource server. Before contacting the authorization server, the MCP client validates that metadata and then builds the authorization server metadata URL. Building means turning the issuer URL into a well-known endpoint. For the issuer `https://auth.example.com`, which has no path component, the first URL to try is `https://auth.example.com/.well-known/oauth-authorization-server`. Kenji should insert validation and URL construction ahead of his first request to the authorization server.